A solo practitioner has built a few tools in Claude for her estate-planning practice and would like to compare notes with other lawyers doing the same, since nobody in her office shares the interest. On October 28, 2026, in the announcement that brought ready-to-use artifacts to Claude for Legal, Anthropic said it was launching the Legal Ambassadors Program. Anthropic describes it as a community for legal professionals who build with Claude, where members share their work and learn from each other. At the time of the announcement, the way in was to join the program's waitlist.